**Decision guide: Enterprise Frontier Safeguards or Enterprise Data Controls?**

On Claude Platform you don't apply for these two separately. An organization that accepts the EFS and Enterprise Data Controls terms receives both. The decision is which one suits a given workspace.

**Choose Enterprise Frontier Safeguards (EFS) when the data must live in your cloud account.** EFS, which is in beta, is Zero Data Retention for eligible organizations using Claude's most capable models. Its customer-owned storage holds Sealed Safety Data (prompts, responses and model reasoning, encrypted in Anthropic's format) in a bucket inside your own cloud account. Your team can't read that data, even though the bucket is yours. Anthropic Human Review is always off, so plan for your own people to receive the Safety Cases that Anthropic sends, investigate them and respond. Safety Cases are the flagged cases found by automated safety monitoring.

**Choose Enterprise Data Controls when the workspace stays on Anthropic-managed storage.** Such a workspace isn't on EFS, because Anthropic stores encrypted copies of its prompts and responses. Enterprise Data Controls offers two options there: encrypting with a customer-managed key, and turning off Anthropic Human Review. Access Transparency can be turned on by either option.

**Holding your own key doesn't settle the choice.** A customer-managed key is one that you keep in your own key management service and that encrypts your data. It works with EFS and also with Anthropic-managed storage. If key control is all you want, both paths provide it, and the location of the stored data is what separates them.